**Our summarizer sends `thinking={"type": "disabled"}` on every call. If we swap in a model that always thinks, won't the Claude Messages API simply ignore that field?**

It won't. Code that turns off thinking, the reasoning Claude does before it answers, fails on a model that always thinks, and Claude Sonnet 5.6 is one such model. Replace the thinking-off setting before you change the model ID. The portable substitute is low effort: it runs on models that always think and also on models that let you switch thinking off. For a move to Claude Sonnet 5.6 from thinking off, begin at `low` effort. Lower effort also leaves Claude able to think about the occasional hard request.